Before recommending a study tool to his evening students, an adult-education instructor wants to know exactly what it adds to Claude. The tool is Studytote, a plugin in the Claude plugin marketplace, and its listing names two kinds of contents. One is a connection: the plugin connects the Studytote MCP server, which connects to studytote.com. The other is a set of five study-coaching skills, each written for a different kind of student request: assignment-coach for understanding and planning a task, exam-prep for revision plans and practice questions, flashcard-review for reviewing saved cards that are due, study-coach for tutoring in general, and whats-due for upcoming deadlines. The instructor can tell his students that Studytote brings one MCP server connection and those five skills.